# Design note: locking down Claude Code cross-session messaging for an organization

## Background

Cross-session messaging lets Claude pass text from one Claude Code session to another. Between sessions on the same machine, Claude Code delivers each message over a per-session socket on that machine, called the inbox socket. These messages never go through Anthropic servers. A session stops receiving them when its `crossSessionInbound` setting is `refuse`.

## Configuration

An administrator can set both the refusal and the tool removal for the whole organization in managed settings:

```json
{
  "permissions": {
    "deny": ["SendMessage", "ListAgents"]
  },
  "crossSessionInbound": "refuse"
}
```

`ListAgents` is the tool that Claude uses to discover sessions, and `SendMessage` is the tool that it sends with.

## Resulting behavior

The inbox socket doesn't go away. Claude Code goes on binding one for each session, then drops every message that arrives on it, and nothing is delivered to Claude.

The policy reaches further than separate sessions. One tool, `SendMessage`, also carries messages to subagents and to agent-team teammates, so denying it removes that messaging for users under the policy.

## Verification

In a session with messaging, `/status` has a `Peer address` row. It holds the session's own inbox address, or the word `unavailable` and a reason when Claude Code couldn't set up an inbox. The row describes the inbox and says nothing about refusal. A session that refuses messages shows no visible change in `/status`, and other sessions on the same machine list it as before. To confirm that the refusal is in force for a session, check the settings files that apply to it.